# Adding a certificate to a tunnel and listing a tunnel's certificates in Python

Tunnel certificates are grouped under their tunnel at the path /v1/tunnels/{tunnel_id}/certificates. Sending GET there lists the certificates as a `SyncPageCursor[BetaTunnelCertificate]`, and sending POST adds one and yields a single `BetaTunnelCertificate`. In the Anthropic Python SDK, these beta requests belong to a resource nested inside tunnels. The listing call is `client.beta.tunnels.certificates.list(tunnel_id, **params)`, and the call that adds a certificate is `client.beta.tunnels.certificates.create(tunnel_id, **params)`.

```python
certificates = client.beta.tunnels.certificates   # client is the SDK client
certificates.list(tunnel_id, **list_params)       # GET
certificates.create(tunnel_id, **create_params)   # POST
```